A misspelled tenant name in Claude for Government cannot be fixed from the portal. For that reason, a tenant administrator who notices it, or any other incorrect detail in what Anthropic prepared, should get in touch with Anthropic before continuing with setup. The place to spot such errors is the first screen of the tenant setup wizard, a summary of Anthropic's prior setup that can be read but not edited, called the **Welcome** step.